# Design note: where per-model instructions go in a Sonnet 5.5 and Opus 5.5 router

**Context.** An agent on the Claude API moves conversations between Claude Sonnet 5.5 and Claude Opus 5.5, replays `thinking` blocks, and wants different instructions for each model.

**Rejected: one top-level prompt per model.** The prefix check requires the conversation before a replayed block to be unchanged, and that includes `system` and `tools`. As observed on 2026-12-16 with `prefix_mismatch_behavior` at `"error"`, separate prompts or tool sets give a 400 when moving from Sonnet 5.5 up to Opus 5.5. Starting on Opus 5.5, visiting Sonnet 5.5 and coming back gives a 400 at the return. In each case the failing block is Sonnet 5.5's. Choosing `"drop_block"` avoids the error but discards the other model's blocks.

A successful test with a different pair proves nothing about this one. Separate prompts pass when the other model's blocks carry no conversation record, as seen with Claude Opus 5, and blocks that a model cannot read never reach the prefix check.

**Chosen for ordinary switches: an appended system message.** Both models share `system` and `tools`. At a switch, the router adds a message to the end of `messages` that says it supersedes the previous model's instructions:

```json
{"role": "system", "content": "These instructions replace the previous model's. Answer briefly."}
```

Other mid-conversation changes use the same channel.

**Chosen for switches inside a tool loop: labeled text in the shared prompt.** During a run of tool calls and results, Claude Sonnet 5.5 can ignore appended system messages. A route that changes models there puts both sets of instructions in the shared `system` text:

```text
Instructions for Claude Sonnet 5.5: answer briefly.
Instructions for Claude Opus 5.5: explain each decision.
```